# Editing a draft announcement about Enterprise Frontier Safeguards

An engineering lead drafted an internal note on Enterprise Frontier Safeguards (EFS), Anthropic's Zero Data Retention (ZDR) offering for eligible organizations. An editor marked four sentences.

> "EFS is generally available and needs no legal review."

EFS is in beta. It is offered under the organization's agreement with Anthropic, such as the Internal use only terms, the Commercial Terms of Service and the Service Specific Terms. Name the agreement that applies.

> "EFS costs us nothing."

Only part of this holds. Anthropic does not charge for EFS, and API pricing is unaffected, as are rate limits and model behavior. The bucket that EFS writes to is still billed by the cloud provider as usual, and that bill includes reads, writes and data egress.

> "Claude Opus 5.6 always carries 30-day retention."

Add the exception. Claude Opus 5.6 requires 30-day data retention unless the organization qualifies to use it with ZDR. Eligibility for EFS allows EFS to be used for this model. An organization with a Legacy ZDR arrangement might not need EFS for it, and should check whether Claude Opus 5.6 can be used under Legacy ZDR.

> "Anthropic's reviewers will handle anything that gets flagged."

That describes one possibility on the default Anthropic managed option, where a small, specialized team at Anthropic or the customer's team reviews Safety Cases, as set through Enterprise Data Controls. With EFS, Anthropic Human Review is permanently off. Safety Cases found by automated safety monitoring are reviewed by the organization's own people.